**How to validate a Claude API eval harness before the first full pass**

An eval harness is the code around the model call: it loads test cases, calls the Claude API and hands outputs to a grader. These steps come before paying for a complete run.

1. **Compare the eval with what ships.** Diff the system prompt, tool definitions, model version, sampling parameters and scaffolding against the production configuration. Make the runner call the app's real entry point, since a re-implemented call silently measures a different setup.

2. **Run a smoke case and read `model` from the response.** The field tells you which model served the request. Once it checks out, assert it on every call. An alias resolving to its snapshot in the documented way is acceptable. Any other mismatch, such as a provider fallback or a capacity reroute, should fail the attempt loudly.

3. **Send an oracle through the whole pipeline.** The oracle is the known-good input: the reference answers themselves, or a variant that should score near 100%.

4. **Send a null baseline through the same pipeline.** This known-bad input can be empty output, a constant answer or the majority class.

5. **Interpret the two controls.** When the oracle does not pass, the harness or the grader is broken. When the null baseline does not fail, the grader is too lenient.

For example, on a ticket classifier eval, feed the expected labels in as the oracle and the most common label for every case as the null baseline. The two runs take minutes and catch most wiring bugs before those bugs cost a full pass.